Carlos wrote a tool for a logistics agent that hands back whatever exception text Python raises. In the logs, the agent tries one unavailable function, fails, and then tries another.

The calculator in the Claude Cookbook "Tool evaluation" notebook (September 10, 2025) handled failures the same way:

```python
except Exception as e:
    return f"Error: {str(e)}"
```

In the sample report, `claude-sonnet-4-6` gave feedback on those messages. It said they helped identify syntax issues but offered no guidance on how to fix them. It also recommended error messages that suggest alternatives when a function isn't available.

Carlos rewrites his errors along those lines. For a calculator like the notebook's, a failed `sqrt` call could return text pointing to `**(1/2)`, and a rejected `^` could point to `**`. Rerunning the evaluation gives him fresh agent feedback on the new wording.